Lena, a product manager, has rewritten her agent's instructions several times during the Agent Battle workshop, a Minecraft contest where most diamonds wins and fewest tokens breaks ties. She wants to know whether the project ships anything else she can adjust, ideally something about mining itself.

It does. The `skills/` directory in `agent-battle/`, part of Anthropic's `anthropics/cwc-workshops` repository, holds an opt-in mining skill. The Agent Battle README describes it in parentheses as "a lever". Opt-in means that using it is Lena's choice. Skills are one of the four parts a participant configures for a Claude Managed Agents agent in this workshop, together with the model, the system prompt and MCP tools.

Her configuration lives in the `AGENT = dict(...)` block of `my_agent.py`. Trying a run with a changed configuration carries little risk on the leaderboard, since only the best single 5-minute run counts and runs don't sum.